**Approved via a vendor's link. Any cases where the data retention exemption still won't apply?**

Yes. The exemption lets Covered Models, meaning the models that require data retention, run under your vendor's Legacy zero data retention (Legacy ZDR) for Claude requests you send through its product. It has two limits.

One concerns the vendor. The exemption takes effect only if the vendor has Legacy ZDR and has also completed its own steps with Anthropic. Your company's approval can't substitute for either condition, so confirm both with the vendor.

The other concerns the type of request. Cyber Verification Program requests fall outside the exemption, even when the vendor meets both conditions.